"Which files are on the release line, and which belong to the redesign?" A release manager is asking because her team translates two lines of work in parallel and she has lost track of what sits where.

Her projects live in General Translation, an AI localization platform for software teams. The General Translation connector lets Claude manage branches, file versions and tags in a project, so she can sort this out from a conversation. The connector's tools for projects and branches include `create_project`, `get_project`, `create_branch`, `list_branches` and `list_branch_files`. She can ask Claude to list the project's branches and then the files on each one. If the redesign turns out to need its own branch, she asks Claude to create it. Tools that change files ask for confirmation before they run.